Credentials live inside vaults and resources inside sessions in Claude Managed Agents, so a Go call on one of them has to place a parent ID somewhere. Adding a credential (`Vaults.Credentials.New`) or listing resources (`Sessions.Resources.List`) puts the parent right after `ctx`. Updating either object puts the child's ID there and moves the parent into the params struct, as `VaultID` for `Vaults.Credentials.Update` or `SessionID` for `Sessions.Resources.Update`. In this example `newAuth` and `updateAuth` are prepared auth unions.

```go
credential, err := client.Beta.Vaults.Credentials.New(ctx, vault.ID, anthropic.BetaVaultCredentialNewParams{
    Auth: newAuth,
})

_, err = client.Beta.Vaults.Credentials.Update(ctx, credential.ID, anthropic.BetaVaultCredentialUpdateParams{
    VaultID: vault.ID,
    Auth:    updateAuth,
})
```